An IT manager at a design agency asks the worst-case question: suppose an attacker does manage to take over the AI coding assistant. Could it then grab the developers' server login keys and send them out? Anthropic addressed this on October 8, 2025, for Claude Code's sandboxing, which confines Claude to set directories (filesystem isolation) and approved servers (network isolation). Anthropic's claim is that "Sandboxing ensures that even a successful prompt injection is fully isolated, and cannot impact overall user security." By Anthropic's account, a compromised Claude Code therefore can't steal a user's SSH keys or phone home to an attacker's server. The claim rests on both boundaries being in place, since Anthropic holds that effective sandboxing requires the two together.